SEP-990, created on 2025-06-04 as a Model Context Protocol (MCP) proposal on enterprise identity provider (IdP) policy controls, states what its extension offers enterprise admins. It gives them two things: visibility into which MCP servers can be used within the organization, and control over that set of servers. The proposal is Final and describes the design as accepted; the current MCP specification and its changelog hold the authoritative requirements.